# Troubleshooting Guide: Delegate and Callback Problems in the Zoom Video SDK for Windows

The Zoom Video SDK reports events to a Windows C++ program through a delegate, a class derived from `IZoomVideoSDKDelegate` whose methods serve as callbacks. The session join example in the partner-built Zoom plugin (anthropics/knowledge-work-plugins) sets three requirements for this mechanism, and each gives you something to check.

**If no callback ever fires, look for the message loop.** According to the example, a Windows message loop is mandatory, and without one the SDK's callbacks never fire. The loop repeats until the `g_exit` flag is set. Each pass drains the pending messages with `PeekMessage`, hands every message to `TranslateMessage` and `DispatchMessage`, and finishes with `Sleep(10)`.

```cpp
while (!g_exit) {
    MSG msg;
    while (PeekMessage(&msg, NULL, 0, 0, PM_REMOVE)) {
        TranslateMessage(&msg);
        DispatchMessage(&msg);
    }
    Sleep(10);
}
```

**If callbacks are being missed, check the order of two calls.** Registration of the delegate has to precede the join. Here `g_sdk` is the SDK object, `MyDelegate` the delegate class and `context` the session context:

```cpp
// CORRECT
g_sdk->addListener(new MyDelegate());
g_sdk->joinSession(context);

// WRONG - callbacks will be missed
g_sdk->joinSession(context);
g_sdk->addListener(new MyDelegate());  // Too late!
```

**If the delegate class covers only the events you use, complete it.** `IZoomVideoSDKDelegate` declares more than 80 pure virtual methods, and all of them must be implemented. An empty body is acceptable for events that the program ignores, as in these two overrides from the example:

```cpp
void onHostAskUnmute() override {}
void onCameraListChanged() override {}
```